**Telling a Claude Tag channel's own setting from an inherited one**

Checking for null is not the way to decide whether a Slack channel's Claude Tag setting is its own or inherited. What decides it is the settings level the value came from. Anthropic's beta Organization API reports that level for every value, with or without `include_inherited=true`, in a response field called `sources`. Get Slack Channel returns it for a channel, and Get Slack Workspace returns it for a workspace:

```
GET /v1/organizations/claude_tag/slack_channels/{id}
GET /v1/organizations/claude_tag/slack_workspaces/{id}
```